Generating a custom spreadsheet from Python, complete with styling, borders and conditional formatting, is among the topics covered by the examples in the `agent/` folder of Anthropic's Excel Demo. That project is a Claude Agent SDK desktop sample built for local development only, and its Python examples need Python 3.9 or later. The Python library that the project uses is openpyxl.